Code that extracts a tool's chart from a Messages API response should not rely on position. With the MCP connector beta header `mcp-client-2026-11-21`, the response may open with `mcp_tool_listing` blocks describing the tools of each Model Context Protocol (MCP) server. The image itself arrives base64-encoded in this shape, possibly next to `text` blocks:

```json
{
  "type": "image",
  "source": { "type": "base64", "media_type": "image/png", "data": "..." }
}
```

To reach it, search the response for the block whose `type` is `mcp_tool_result` and read that block's `content`.